**Code walkthrough: three red flags in per-case eval scores**

This Python function audits results from an eval of a Claude API application. It takes dictionaries that map case IDs to scores between 0 and 1: one for the baseline, one for a variant known to be clearly weaker, and one for a variant known to be clearly stronger.

```python
def red_flags(baseline, weak, strong):
    def mean(scores):
        return sum(scores.values()) / len(scores)

    return {
        "no_headroom": mean(baseline) >= 0.95,
        "all_near_zero": all(mean(s) < 0.02 for s in (baseline, weak, strong)),
        "inverted": [c for c in strong if weak[c] > strong[c]],
    }
```

`no_headroom` is a rough test of difficulty headroom, which is judged from the spread of existing results. At roughly 95% or more, the eval cannot discriminate among the top systems. A hillclimb (iterating on the prompt or configuration against the eval) is still worth running in that state, although it will mostly change cost or latency. Tell stakeholders so in advance.

`all_near_zero` catches the opposite pattern, with 0.02 as an arbitrary cutoff for this example. When everything scores about 0%, the usual explanation is a bug in the cases or the grader. An impossible task is the rarer cause.

`inverted` lists the items on which the weaker variant outscored the stronger one. The list works as a smoke test. Real inversions happen, but far more often the case or the grader is broken, so open each listed item and read its prompt, its expected answer and its grading closely.